Custom tools may return results that contain URLs, and by default a Bedrock-hosted Managed Agents agent defined with the Anthropic Terraform provider lets `web_fetch` fetch URLs from all of those tools. A configuration can narrow this to no custom tool, to a chosen few (`only`) or to every tool but a few (`except`). Any tool it names has to be a custom tool declared in the same `tools` array. On the `anthropic_beta_bedrock_agent` resource, the attribute for this is `web_fetch.url_sources.client_tool_results`.

```terraform
url_sources = {
  client_tool_results = { none = {} }
}
```